The Lawstronaut plugin for Claude, which links Claude to a Model Context Protocol server of legal data, is built for three uses according to its marketplace listing: AI-powered legal research, compliance workflows and enterprise automation. The listing also tells users they can "research, draft, automate compliance, and build legal AI workflows" using Lawstronaut's legal data.